**Who holds veto power in MCP**

Veto, the ability to act alone, and the authority to appoint and remove Core Maintainers are powers that the Model Context Protocol (MCP) project attaches to a single role, on top of all Core Maintainer duties and privileges. A contributor cannot work up the ladder to it the way a Member advances to Maintainer, because it has no advancement path. It is the project's founding role, its tenure is lifelong, and its name is Lead Maintainer.